**Onboarding memo: token counting rules for our TypeScript Claude service**

Welcome to the team. Our service sends prompts to `claude-opus-5-6` through the Claude API, and sooner or later you will want to know how large a prompt is in tokens, the units in which Claude measures text. Three rules apply.

*Rule one: ask the API.* The Claude API has an endpoint for this job, called `count_tokens` and reached with `POST /v1/messages/count_tokens`. We call it through the Anthropic TypeScript SDK, where `client` is the SDK client, `model` holds the model ID and `messages` holds the conversation to measure:

```typescript
const resp = await client.messages.countTokens({model, messages});
console.log(resp.input_tokens);
```

Watch the mixed naming. The method is camelCase, `countTokens`, but the number comes back in a snake_case field, `input_tokens`.

*Rule two: no borrowed tokenizers.* Adding `gpt-tokenizer` to a JavaScript project, or `tiktoken` to a Python helper script, looks like a quick way to get an estimate. Any figure from those tools, or from similar ones, is wrong for Claude. `tiktoken` belongs to OpenAI, and it reports roughly 15-20% fewer tokens than Claude uses on typical text. The shortfall is much larger when the input is code or is written in a language other than English.

*Rule three: count with the model that will run the prompt.* Token counts are specific to each Claude model. Since our inference requests go to `claude-opus-5-6`, the `model` value passed to `countTokens` must be `claude-opus-5-6` too. If a request is routed to a different model ID, count it under that ID.